**I ran an alts brief in Claude for Financial Advisors and got zero positions back. That means my client has no alternatives on that platform, right?**

Not necessarily. The alts-brief skill in Anthropic's Claude for Financial Advisors plugin notes two possible explanations for a zero result from an alternative-investments platform: the client may hold nothing there, or the advisor may not be entitled to see that book. The skill tells Claude not to assert which of the two is true. If you expected positions to appear, the skill has Claude suggest that you confirm your entitlements, meaning your access to that client's book on the platform.